**Q: I've been searching PyPI for the Managed Agents SDK and can't find it. What's the package called?**

There is no separate "CMA SDK". Claude Managed Agents (CMA) is a hosted REST API, and you drive it through the beta surface of the standard Anthropic SDK by creating agents and sessions and streaming events. In Python, the relevant namespaces are:

- `client.beta.agents` for creating agents
- `client.beta.sessions` for creating sessions
- `client.beta.sessions.events` for streaming and sending events

```python
from anthropic import Anthropic

client = Anthropic()
```

The Claude Cookbook notebook for MongoDB Atlas and Managed Agents (June 22, 2026) installs `"anthropic>=2.0.0"` for this purpose. The `claude-agent-sdk` package is not the client for CMA. That is the Claude Agent SDK, a different product that runs the agent loop inside your own process.